**Troubleshooting: a batch or file is missing from the Claude Console workspace you checked**

*Symptom.* Code sent a request to the Claude API that created a batch or a file. A teammate looks for it in the team's `staging` workspace and does not find it.

*Background.* A Claude Console organization holds members, service accounts (identities for programs), Developer API keys, and workspaces. Files, batches, and limits sit one level down, inside the workspaces. Every organization has a default workspace, and more can be added, for instance one for each team or environment. An added workspace can have its own members and its own spend and rate limits.

*Likely cause.* The request ran in a different workspace. Each request to Claude runs in exactly one workspace, and the files and batches it creates stay there.

*Checks.*

1. Identify the credential the code used. If it was a Developer API key, find out which workspaces it covers, since such a key calls Claude in one workspace or several. A Console Admin API key is a different thing: it manages the whole organization, and only admins create it.
2. Look in each workspace the key covers, and include the default workspace if it is one of them.
3. Confirm that everyone means the same organization. A Claude Enterprise organization, used for Claude apps such as claude.ai, also holds files, alongside members, chats, and projects. Workspaces and batches are part of a Claude Console organization.

*Resolution.* Work with the batch or file in the workspace where it was created, and have future requests run in `staging` if the team wants their files and batches kept there.